The webhook endpoint at a translation agency misbehaves only on long jobs. It receives `session.status_run_started` for a Claude Managed Agents session, processes all queued work, and replies afterwards. For a large document set, the reply comes too late and the delivery times out.

The agency uses a self-hosted sandbox, where its own worker executes the agent's tools, and the mistake is awaiting the queue drain inside the HTTP handler. A session run lasts longer than the webhook delivery timeout allows. The handler should acknowledge the delivery and let the drain, the loop that claims work items and services them until the queue is empty, continue as a background task. In Python:

```python
# Wrong inside the handler: await drain()
asyncio.create_task(drain())
return {"status": "accepted"}
```

One more condition applies: the process has to stay alive until the drain finishes, even though the response has already gone out.